Working out which endpoint or scope fits a job, reading the contract of an endpoint, and making REST calls are all part of building on the Remote.com REST API at developer.remote.com, which covers global HR, payroll and EOR. For these tasks, the Remote.com plugin in the Claude marketplace includes a skill called `remote-api-integration`.